**`request_id` in a Claude Code permission request**

`request_id` identifies one relayed tool approval prompt that Claude Code sends to a channel server, an MCP server bridging the session to a chat app. It is five lowercase letters drawn from `a`-`z` without `l`, so it never reads as a `1` or `I` when typed on a phone. Include it in the outgoing prompt so the user can echo it in the reply. Claude Code accepts only a verdict carrying an ID it issued. The local terminal dialog doesn't display the ID, so the server's outbound handler is the only way to learn it. Channels are in research preview.